**Q: I've seen that Claude's in-conversation system messages are marked eligible for zero data retention and HIPAA. Which endpoint does that refer to? Is there a special route I'm supposed to call?**

The applicable endpoint is `/v1/messages`, the regular Messages API endpoint, used with `role: "system"` messages. Both the zero data retention (ZDR) eligibility and the HIPAA eligibility of mid-conversation system messages apply to it.

You use the feature by shaping an ordinary request to that endpoint: append a `{"role": "system"}` message to `messages` at the point where the new instruction should take effect, on a supported model such as Claude Opus 5. For ZDR, restrictions apply to Covered Models.